A product manager is moving to another team, and Chloé, who writes internal tools for the studio, has to hand the manager's common area in Zoom Team Chat over to a successor. She found a call that makes someone an administrator, but her task is to change who owns the area.

That area is a shared space, and the Zoom Team Chat API has a dedicated operation for transferring its ownership. The Team Chat reference in the partner-built Zoom plugin for Claude lists it under the Shared Spaces tag:

```
PATCH /chat/spaces/{spaceId}/owner
```

The operation ID is `transferSpaceOwner`, and the summary is "Transfer shared space ownership". It is the only operation listed on the `/owner` path. Promoting members to administrators is separate and uses `POST /chat/spaces/{spaceId}/admins`.